Last week a QA tester pasted a long stack trace into Claude Code, where it collapsed into a small `[Pasted text]` pill. Today the same crash is back. She remembers the exception name but none of the words she typed around the paste, and she has been stepping through old prompts one at a time to find it.

Prompt history search gets her there faster. Claude Code 2.1.314, released October 30, 2026, improved it so that Ctrl+R matches text inside collapsed `[Pasted text]` pills as well. The pasted content is searchable even though the prompt shows only the pill.

She presses Ctrl+R and types the exception name, and a prompt whose paste contains that name counts as a match. If nothing turns up, `claude --version` tells her whether her install is older than 2.1.314.